Should a bicycle retailer's competitor-price checker be allowed online? Its developer copied settings from the company's general office helper, and now the checker has no way to look at other shops' pages. On Claude Managed Agents, the toolset `agent_toolset_20260401` includes two web tools, `web_search` and `web_fetch`, and each has its own `enabled` switch in the `configs` array. The price checker's job needs the web, so its `tools` value for `client.beta.agents.create` in the Ruby SDK turns them on:

```ruby
tools = [
  {
    type: "agent_toolset_20260401",
    default_config: {permission_policy: {type: "auto"}},
    configs: [
      {name: "web_fetch", enabled: true},
      {name: "web_search", enabled: true}
    ]
  }
]
```

The office helper is a different case. A general-purpose or open-ended job keeps both entries at `enabled: false`, and its user is told how to switch them on. Only a job that, as described, needs the web gets `enabled: true`.